Duplicate text is a display pitfall of fallback in Resumable Messages, a Claude API beta that uses the header `resumption-2026-10-08`. After Claude refuses and another model takes over, a `fallback` block marks the handoff. Text from the refused output with no tool result after it remains ahead of that block, and the other model starts it again behind the block. An application that renders the whole `assistant` message shows both versions. The fix is to hide the first version on screen without deleting it from `messages`.